# Worked example: a Go language server in a Claude Code plugin

Suppose a Claude Code plugin should run `gopls` for `.go` files. Language servers speak LSP (the Language Server Protocol), and a plugin configures them under `lspServers` in `.claude-plugin/plugin.json`.

```json
{
  "lspServers": {
    "go": {
      "command": "gopls",
      "args": ["serve"],
      "extensionToLanguage": { ".go": "go" }
    }
  }
}
```

Here `go` is the server name. Two of the three fields are required:

- `command` names the language server binary. It cannot contain spaces unless the value starts with `/`, which is why `serve` goes in `args` and not in `"gopls serve"`.
- `extensionToLanguage` maps file extensions to LSP language IDs. It needs at least one entry, and each key begins with a dot.

`args` is optional, as are these fields that the config could gain later:

| Field | Purpose |
| :- | :- |
| `env` | Environment variables for the server process |
| `initializationOptions` | Options sent in the initialize request |
| `settings` | Settings sent by `workspace/didChangeConfiguration` |
| `workspaceFolder` | Workspace folder path for the server |
| `diagnostics` | Whether diagnostics are pushed into context after edits; `true` by default |

Spelling counts, because each server config is a strict object and any key it does not recognize fails validation.

The inline map is one of three accepted forms. `lspServers` can instead hold a `.json` file path, or an array whose entries are paths or inline maps. Whichever form is used, Claude Code loads `.lsp.json` from the plugin root first and the declared configs afterward, in order. If `.lsp.json` already defines a server called `go`, the manifest's `go` entry replaces it, since a name declared later wins.